**An `api-error` caused by too many cache breakpoints in a Claude Code mod**

If a Claude Code mod adds `cache: true` to a fifth text block and then finds `api-error` in the result's `reason` field, it has passed the Claude API's limit. Each flagged block is a cache breakpoint, the point up to which the API caches the start of a request, and four per request is the maximum. The limit applies to requests made with `$.model.complete`, whose block arrays need Claude Code v2.1.292 or later.